Fund documents appear on AngelList's list of lookups that take fund managers too much time and should be instant. Two tools named for documents are offered to Claude users through the Claude marketplace, one with a get prefix and one with a download prefix:

```
get_document
download_document
```

Both belong to the AngelList plugin, which is built on AngelList MCP.